**Whose plan ends up in the todo list?**

An agent on the Claude API that tracks work with a todo list tool benefits when the entries come from the stronger model's plan. Getting there takes one sentence of the developer's own in the executor's prompt, naming the agent's planner tools and directing the executor to seek guidance before using them. This funnel-in sentence supplements the early-call pattern in Anthropic's suggested system prompt for the beta advisor tool (`advisor_20260301`), and it applies to any planner-like tool.